Pricing for Claude Opus 5 (`claude-opus-5`, a legacy model) is quoted per million tokens, abbreviated MTok. Input is $5 / MTok and output is $25 / MTok, so an output token costs five times as much as an input token. Requests sent through the Batch API are discounted 50% on input and output alike, which works out to $2.50 and $12.50 per million tokens.